The quality loop in anthropics/cwc-long-running-agents is made of three primitives. The Default-FAIL contract starts every criterion as `false` until evidence has been opened. The fresh-context evaluator is a separate agent that grades work it never saw being built. The agent-maintained handoff has the agent write progress notes and commit to git for the next session. Beyond these three, the repo includes two operator-control hooks for times when a person wants to watch or intervene.